# Sprint plan: splitting browser agent hardening into tickets

Our Python agent runs `claude-opus-5-6` on the SDK browser toolset (beta). Six safety steps remain before it leaves the throwaway browser. Tickets are grouped by who enforces them.

**Configuration tickets.** The SDK applies these through the policies and the callable we pass.

1. Write `url_policy`, the function that refuses every `navigate` URL the task doesn't need. We author it, and production readiness is on us, including hostnames and URLs that an attacker plants in page content.
2. Confine uploads and downloads, or leave uploads off.
3. Gate consequential members (browser actions with consequences) with `confirm`.

**Driver tickets.** The driver is our class that operates the browser.

4. Intercept requests. Clicked links, submitted forms, redirects, and a page's own requests are visible to the driver and not to the policy, so check them there with the policy's rules.
5. Support ticket 1 by aligning scheme handling. `claude-opus-5-6` can write a bare `example.com`. Our policy prepends `https://` before reading the host, but `navigate` gets the original string. Applying the policy's test in the driver makes the browser open what was checked:

```python
SCHEME_PREFIX = re.compile(r"[a-z][a-z0-9+.-]*:", re.IGNORECASE)


def navigate(self, context, input):
    url = input.url
    if url not in ("back", "forward", "reload") and not SCHEME_PREFIX.match(url):
        url = f"https://{url}"
    page = self.backend.goto(url, input.tab_id)  # backend is our own wrapper
    return BetaBrowserNavigateResult(url=page.url, status=page.status, title=page.title)
```

**Infrastructure tickets.** The SDK handles neither.

6. Put egress policy (outbound network rules) on the container, so the network blocks what the driver can't see.
7. Isolate the browser host, giving each session a dedicated container or VM.